**How do I remove every entry from one of a Claude Tag Bundle's repository lists?**

Send an empty list in your client's own syntax. A Go program passes `[]string{}`, a Java program passes `List.of()`, and other clients pass `[]`. On the CLI, the read-only list is cleared with `--read-only-repository '[]'` and the write access list with `--repository '[]'`. Claude can still keep some access afterward: running sessions hold what they already copied, for example, and access that the lists never showed stays in the Bundle. The request is Update Bundle Repositories, from the beta Claude Tag API for Claude Enterprise organizations only.